Claude Code users who want a collaborator for choosing high-impact scientific problems start by adding a plugin marketplace:

```
/plugin marketplace add anthropics/life-sciences
```

Once that has run, a second command installs the skill, with the marketplace name `life-sciences` written after the `@` sign:

```
/plugin install scientific-problem-selection@life-sciences
```

Together these two commands bring the Scientific Problem Selection skill into Claude Code.